Can a team skip the whole cleanup when no second tunnel played a part in its wrong Claude Enterprise MCP tunnel domain or ID? It can't. Each setup token that it got for the correct tunnel must end up revoked, so an Owner handles those that are still unrevoked, and a Helm team also removes the `tunnel-setup` Secret if one exists. The tokens appear under **Setup tokens**, and this work is step 1 of revoking the unused credentials, which is always done.